**A Bundle of ours has a `slack_workspace` target. Is that just a label on the workspace, or does it reach the channels inside?**

It reaches them. A Claude Tag Bundle, a named set of access such as connectors and repositories, that is attached through a `slack_workspace` target also covers the channels of that workspace.

Apply two matching rules when you audit with the Claude Tag API (beta, Claude Enterprise only). Match a target's `slws_` ID to the workspace and to all of that workspace's channels. Match a target's `slch_` ID to one channel. In an Enterprise Grid, sharing a channel with another workspace changes which Bundles apply there, so shared channels can differ from this mapping.